**Pulling the verdict out of Claude's grading reply**

A grading reply from Claude is expected to contain reasoning plus a label in `<correctness>` tags, and scoring needs the label alone. After building the grader prompt and obtaining Claude's text as `completion`, a Python regular expression captures the label, strips whitespace, and fails with an error when the tags are absent:

```python
match = re.search(r"<correctness>(.*?)</correctness>", completion, re.DOTALL)
if match:
    return match.group(1).strip()
else:
    raise ValueError("Did not find <correctness></correctness> tags.")
```

These steps finish the model-based `grade_completion(output, golden_answer)` function in "Building evals", a Claude Cookbook recipe published March 3, 2024.